Auto mode in Claude Code is available on Amazon Bedrock, Google Cloud (Google managed), and Microsoft Foundry, with minimum Claude Code versions for certain models. Running auto mode with Opus 4.6 or Sonnet 4.6 on these three providers requires Claude Code v2.1.328 or later. With Haiku 5.5, auto mode on the same providers requires Claude Code v2.1.293 or later.